**The shape of a Compliance API error**

Failures from the Claude Compliance API arrive in the same format as other Claude API errors. Three things are present: a status code outside the 2xx range, a `request-id` header on the response, and a JSON body whose `error` object holds a `type` and a `message`. The `request-id` value identifies the failed call, and it belongs in any escalation to support.

A key that lacks the scope an endpoint demands produces a typical example:

```json
{
  "error": {
    "type": "permission_error",
    "message": "Missing required scopes. Got: ['read:compliance_activities'] Needed one of: ['read:compliance_user_data', 'read:org_audit']"
  }
}
```

The `type` is `permission_error`. The `message` lists the scopes that the key carries after `Got:` and the acceptable scopes after `Needed one of:`.

The fields differ in how far a program can rely on them. Status codes and `error.type` values form part of the API contract, so client logic should branch on those two. Message text is steady enough to paste into an operations runbook, but it might be reworded over time, which makes it a poor basis for matching.

Occasionally two responses have the same status code and the same type. When such a response includes an error code in `error.details.error_code`, that code separates them. When it includes none, the message is what distinguishes them. Two 400 responses show the use of the code: `transcript_page_read_limit_exceeded` marks a session transcript page that is too large to read, and `api_key_not_restricted_to_organization` marks a key that must be replaced with a new one.